Turning clinical documentation into claim-ready diagnosis codes is the job of one skill in Anthropic's Claude for Healthcare plugin. A user who says "code this chart", "what diagnosis codes apply", "assign ICD-10 codes" or "code this encounter" is asking for billable ICD-10-CM codes drawn from a clinical note, chosen as a professional coder would choose them for the claim. The skill meant for those requests is named `icd10-cm-skill`, and its file is `plugins/healthcare/skills/icd10-cm/SKILL.md` in the anthropics/healthcare repository on GitHub.